**New to add-ins here. How do I get Claude into my own copy of Excel?**

Installing Claude for Excel yourself takes three steps:

1. Open the "Claude for Microsoft 365" listing on Microsoft AppSource (https://marketplace.microsoft.com/en-us/product/office/WA200010725?tab=Overview). Note that the listing carries that name, not "Claude for Excel".
2. Select "Get it now" to install the add-in.
3. Open Excel, activate the add-in, and sign in with your Claude account.

The add-in is available on Pro, Max, Team, and Enterprise plans. It runs on Excel on the web and on supported Windows and Mac builds of Excel.